**Telling a filesystem server its allowed directories from the MCP Inspector**

`@modelcontextprotocol/server-filesystem` finds out which directories it is allowed to use by calling `roots/list` on its client. When that client is the MCP Inspector web client, the advertised entries are configured per server and offered via the `roots` client capability. To set them, open the server's settings from its row on the Servers screen and edit the option named **Roots**.